After registering her company's identity provider with Anthropic, Sofia, a site reliability engineer, wants to know whether Anthropic is fetching its signing keys. Her current workaround is searching the provider's access logs by hand.

The issuer object returned by Create Federation Issuer (`POST /v1/organizations/federation_issuers`, a beta Claude API endpoint for workload identity federation) includes `poll_status`, the live state of Anthropic's polling of the issuer's JWKS, its signing key set. In the example response it looks like this:

```json
"poll_status": {
  "consecutive_failures": 0,
  "last_fetched_at": "2019-12-27T18:11:19.117Z",
  "next_poll_at": "2019-12-27T18:11:19.117Z"
}
```

`consecutive_failures` is a number, and the other two are timestamps. The field is also populated on single-issuer retrieval and list responses. Sofia should expect null at times: typically for inline-key issuers, before polling has started, or when status is temporarily unavailable. Creating the issuer needs an `org:admin` OAuth token, not an Admin API key.